**Linting only after Claude Code changes a file**

To have a lint script run when Claude writes or edits a file, and not on other tool calls, add a hook to a Claude Code settings file such as `.claude/settings.json`. The configuration nests three levels: the event is `PostToolUse`, the filter on tool name is `"matcher": "Edit|Write"`, and the handler is a shell command with `"type": "command"` that points at the script.

```json
{
  "hooks": {
    "PostToolUse": [
      {
        "matcher": "Edit|Write",
        "hooks": [
          { "type": "command", "command": "/path/to/lint-check.sh" }
        ]
      }
    ]
  }
}
```